**My Claude Code SessionStart hook names sessions with `sessionTitle`, but I don't want it clobbering names I chose myself. How do I detect those?**

Inspect `session_title` in the hook's input before emitting `sessionTitle`. That field contains the session's custom title and appears when one has been set, for instance through `--name`, `/rename`, an earlier hook's `sessionTitle` output, or the Agent SDK's `renameSession()`. If it is present, leave `sessionTitle` out of your output and the existing name is not overwritten by your hook.

A session you never named may still show a generated title. Claude Code doesn't treat that as a custom title, so it won't appear in `session_title`, and your check will see such a session as unnamed.